The IT administrator of a furniture manufacturer stores keys in Microsoft's cloud and wants the company's Claude Workspaces encrypted with one of them. Before writing the request, she needs a list of the values to collect.

The Claude API supports Azure Key Vault through `POST /v1/organizations/external_keys`, which creates an external key config for her organization. The Azure `provider_config` needs four fields. `type` is `"azure"`. `key_name` is the name of the key within the vault. `tenant_id` is the Azure AD tenant ID. `vault_uri` is the Key Vault data-plane URI, which takes the form `https://{vault-name}.vault.azure.net` or `https://{hsm-name}.managedhsm.azure.net`.

```json
{
  "provider_config": {
    "type": "azure",
    "key_name": "<key name in the vault>",
    "tenant_id": "<Azure AD tenant ID>",
    "vault_uri": "https://{vault-name}.vault.azure.net"
  }
}
```

She replaces `{vault-name}` with the name of her vault.